A Claude Enterprise tenant is built around one parent organization, the top-level container that centralizes identity. Organizations linked to that parent come in two kinds. In claude.ai organizations, users chat and store content. In Claude Console organizations, users manage Claude API workloads. The Compliance API relies on this structure when describing what its endpoints return.